An MCP (Model Context Protocol) client that tries to register a plain `http` webhook callback has its subscribe request rejected, because TLS is required to keep payloads and the signing secret from being read in transit. If a secret does leak, the damage is limited because every subscription has its own, and the client can rotate it using a grace window in which deliveries are dual-signed. SEP-3415, the Events extension (created 2026-10-05), sets these rules for `https` callbacks and for the `delivery.secret` field.